Is this stock expensive next to its peers? A wealth adviser gets that question from a client and wants a picture that answers it quickly. The report template of S&P Global's earnings-preview-beta skill includes an LTM P/E comparison, where LTM P/E is the share price divided by the sum of four quarters of earnings per share.

It is a horizontal bar chart sorted in descending order of P/E. The subject company, the one being previewed, is highlighted in navy (#1a1a4e), and competitors are light blue (#85c1e9). Where the navy bar sits shows at a glance whether the company trades at a premium or a discount to peers. The `createPEChart` helper does the sorting:

```js
createPEChart('chart-pe-comp', [
  { label: 'COST', pe: 52.3, isSubject: false },
  { label: 'WMT', pe: 28.1, isSubject: true }
]);
```